**Q: Create call returned `workspace_created_incomplete`. Where's the new workspace's ID?**

It is in the error's details. In the Claude platform Workspaces API, the `WorkspaceCreatedIncompleteErrorDetails` object has two fields: `error_code`, whose value is `"workspace_created_incomplete"`, and `workspace_id`, a string giving the ID of the Workspace that the request created.

This error has HTTP status 503. It means that the Workspace was created, but some of what the request asked for did not take effect, or may not have. Don't send the create request again. Read the error's `message`, which says what to do with the Workspace at `workspace_id`.